A solo podcaster complains to a friend that going live on several sites means clicking through screen after screen. She already drafts her show notes with Claude and asks whether anything claims to cut down the clicking.

Her friend points to the Restream listing in the Claude marketplace. It describes the plugin as "an AI-powered streaming agent that gets you live everywhere with less clicking," and it invites users to "Make Restream a native part of your AI workflow."

That description is the listing's own claim about the plugin. The capabilities it states behind the phrase are scheduling, broadcasting and managing live streams on 30+ platforms directly from Claude, making clips, and reading viewer chat. She can try it with the page's "Add to Claude" button and judge the reduction herself.